# Design note: failure handling in an automated plugin publisher

Our pipeline creates plugins with the Python SDK through the Plugins API, a Claude Enterprise-only API that organizations with HIPAA readiness cannot use. The core call maps to `POST /v1/organizations/plugins`:

```python
client = anthropic.Anthropic()

with open("dist/sales-toolkit.zip", "rb") as archive:
    plugin = client.organization.plugins.create(
        files=[archive],
        release_notes="First release",
    )
```

On success we record `plugin.id` and `plugin.served_version_id`. On failure we account for one SDK behavior: it can send a failed upload again by itself. The error we see may therefore follow an earlier attempt. Failures fall into four classes.

**Fix the request.** A `400` for broken upload requirements, a `413` for a body over 200 MB, a `403` for targeting a member's personal marketplace, and a `404` for a `marketplace_id` outside our organization all stop the job. For the `404`, we fetch the correct ID by listing marketplaces.

**Retry with backoff.** A `409` with no `error_code` signals a concurrent upload of the same name to the same marketplace, or a name held by a plugin that the API does not list. After more than a few minutes of this, we change the manifest `name`.

**Switch to a version upload.** A `503` `registration_pending` says the plugin was created with incomplete registration. We do not resend, and upload the same files as a version of `details.plugin_id`.

**Investigate first.** After any other `5xx`, we check whether the upload was stored, since the plugin might exist. `409` `plugin_name_taken` gets the same check when our earlier attempt could be the cause. We add a version to `details.plugin_id` only if it is our intended plugin, because another person might have made it. Otherwise, or if that ID is absent, we change the manifest `name`.